A Claude-based rule framework was the tool one Salesforce product team used for an API migration. With it, the team migrated 33 API endpoints in 13 days. The team had estimated the work at 231 person-days, and Anthropic's Salesforce case study, originally published Oct 26 2026, lists the result as an API migration that was 18x faster.